To size a prompt cache miss in the Claude Messages API, a developer needs to know how many input tokens a matching prefix would have served from cache. The response estimates that figure in `cache_missed_input_tokens`, which sits in `diagnostics.cache_miss_reason`. The number is approximate. Code that reads it should check the reason's `type` first, since `previous_message_not_found` and `unavailable` carry no such field, as in `{"type": "unavailable"}`. Only `model_changed`, `system_changed`, `tools_changed` and `messages_changed` include it.